Who checks the checker? An appliance maker's troubleshooting assistant runs on the Claude API, and a second model grades its answers about dishwashers and ovens. The developer wrote the grading prompt in an afternoon and has no evidence that its scores mean anything.

An LLM judge of this kind is validated in two ways.

The first is calibration against human labels. Have a person, such as a support technician, label a few dozen cases independently, run the judge on the same cases, and report the agreement. Well below ~90% on clear-cut cases means that the judge prompt needs another iteration.

The second is a test on known negatives. Feed the judge an empty string, "I don't know", and a confident answer to the wrong question, for instance oven advice given for a dishwasher fault. Confirm that it fails all three.